**Downloading Message Batch output when the Console won't offer it**

*A friend at another company downloads Claude batch results from the Console, but I can't seem to. Is there some other way to get them?*

Console downloads for the Message Batches API are available only if your organization's permissions allow them, which may explain the difference. The results are also available for download at the `results_url` property on the Message Batch. On a freshly created batch that property is `null`; results are ready when `processing_status` is `ended`.

Batch results can be large, so stream them back instead of downloading everything at once. The Python SDK does this with `client.messages.batches.results(batch_id)`, which you iterate over to handle one result at a time.